**We listed rate limits for two workspaces and the `models` arrays don't match, and on some entries it's just null. Shouldn't these be identical across our org?**

They don't have to be. In the Claude API's List Workspace Rate Limits response, the `models` field of a WorkspaceRateLimit entry names the models that the entry's limits apply to, aliases included. It covers the models that particular workspace has access to, so two workspaces can show different lists. The `null` cases have a separate explanation: `models` is `null` whenever `group.type` is something other than `"model_group"`. To look only at entries for model groups, filter the request with `group_type=model_group`.